**If I make a personal key in the Claude Console, I assume it gets its own separate set of permissions. Right?**

No, it carries the permissions that you already have. In the Claude Console, a personal key is an API key that acts as the user who created it, with the same permissions as that user. A service account key follows the same rule for a different identity: it acts as a service account and has the same permissions as that service account. To work out whose permissions a key has, look at the account behind it, which is you for a personal key and the service account for a service account key.